A wedding planning platform has two teams facing expired certificates. One issues its own certificate for the stack that connects Claude to vendor data. The other runs a second Docker Compose machine that got its certificate as a copy. Both found the same renewal steps and wonder whether to follow them.

Neither should. A Claude Enterprise MCP tunnel's renewal steps are for a server certificate issued by the setup component, and they run in a cluster or on the first host. Two kinds of install skip them:

- **You issue the certificate.** You renew the server certificate yourself.
- **An added Docker Compose host copies it from the first host.** Don't renew on the added host. If the first host's certificate also needs renewal, renew it there. Then copy the new certificate.

A research preview tunnel follows this only on release 3.0.0 or later.